**`EnvironmentWorker` gives a custom tool 325 seconds**

`EnvironmentWorker` is one of two helpers that can serve custom tools for a Claude Managed Agents session; the session tool runner is the other. Under either helper a custom tool call gets 325 seconds, and creating the session with async tools does not change that. The `bash` tool has its own limit of about 5 minutes. A custom tool escapes the clock only when your own code answers it without either helper, which makes that arrangement the right home for longer work.